**Q: My shop's hours change with the seasons. Once my site from WeInc's Instant Website is up, how do I update it?**

You ask Claude. A site made with Instant Website by WeInc is changed through the chat: tell Claude about the new hours, a new service or a different headline you want. Claude edits the words in the chat and publishes the change when you say so, which means an edit waits for your go-ahead before it reaches the live site. The plugin's `read_website` and `edit_website` tools are the ones for changing the words, and "Change my website" is one of its listed starter prompts.